Advertisers who run Facebook and Instagram campaigns and want Claude's help with them can look on the Claude marketplace for a plugin covering account audit, creative fatigue, audience overlap, a pixel and Conversions API check, campaign build, budget and bid review, and lead ads. That set of Meta advertising skills is published under the name Meta Ads Skills by PaidSync.ai.